Your browser's current sign-in decides which Anthropic organization appears when you follow a link to the Claude Console. For an Enterprise Frontier Safeguards (beta) setup, sign in before using such links, and do it in the way that grants the Admin role. In the AWS Console, open the **Claude Platform on AWS** service page, choose **Admin**, then click **Sign in**.